# Rendering and Reading PDF Pages with pypdfium2

Anthropic's GitHub repository anthropics/claude-agent-sdk-demos contains a multi-agent research system, and that system includes a pdf skill. One of the skill's files, `research-agent/.claude/skills/pdf/REFERENCE.md`, is titled "PDF Processing Advanced Reference". It holds advanced PDF features, detailed examples and additional libraries that the main skill instructions do not cover.

The first library it presents is pypdfium2, a Python binding for PDFium, which is Chromium's PDF library. The library is listed under the Apache/BSD License. The reference calls it excellent for fast PDF rendering and image generation, and says it serves as a replacement for PyMuPDF.

Rendering means turning a page into a bitmap, a grid of pixels. In the reference's example, the document is opened as a `PdfDocument`, index 0 selects the first page, and `render` produces the bitmap. A `scale` of 2.0 gives higher resolution, and `rotation=0` leaves the page unrotated. The method `to_pil()` converts the bitmap to a PIL Image, which can then be saved.

```python
import pypdfium2 as pdfium
from PIL import Image

pdf = pdfium.PdfDocument("document.pdf")
page = pdf[0]
bitmap = page.render(scale=2.0, rotation=0)
img = bitmap.to_pil()
img.save("page_1.png", "PNG")
```

A document can also be iterated page by page with `enumerate`. The reference uses this loop once to save every page as a JPEG at scale 1.5 and quality 90, and once to pull out each page's text:

```python
for i, page in enumerate(pdf):
    bitmap = page.render(scale=1.5)
    img = bitmap.to_pil()
    img.save(f"page_{i+1}.jpg", "JPEG", quality=90)

for i, page in enumerate(pdf):
    text = page.get_text()
    print(f"Page {i+1} text length: {len(text)} chars")
```